**Q: When did Claude get the feature that connects to bank accounts, and which plans have it?**

That feature is Personal Finance in Claude, which Anthropic announced on November 5, 2026. The announcement said that it would start rolling out in beta that same week, on three plans: Pro, Max, and Ultra. The rollout was for the US.

Personal Finance lets a person connect bank and card accounts to Claude with read-only access and ask questions about balances and transactions in plain words. Because the November 5 announcement described the start of a beta rollout, Anthropic told users to open the feature once they saw Personal Finance in Claude's sidebar.